`extraKnownMarketplaces`, `strictKnownMarketplaces`, and `blockedMarketplaces` are Claude Code settings keys that accept marketplace `source` values. A marketplace is a catalog of plugins that Claude Code fetches from a git repository, a URL, or a local path. In this example, `extraKnownMarketplaces` registers a marketplace with a `github` source:

```json
{
  "extraKnownMarketplaces": {
    "stable-tools": {
      "source": { "source": "github", "repo": "your-org/stable-tools" },
      "autoUpdate": true
    }
  }
}
```